Pinning a Claude model ID freezes one layer of the system and leaves another free to change. The frozen layer is the model weights: for an ID like `claude-haiku-4-5-20251001` (Claude Haiku 4.5), they stay fixed. The other layer includes the logic that handles sampling, the classifiers used for safety and the router for requests, and it can be updated while the ID stays the same. These components are collectively called the serving infrastructure.